Building, testing and distributing a skill for Claude, meaning a workflow that a user teaches Claude once so that Claude applies it consistently, are the three stages covered by a guide that Anthropic released for download on January 29, 2026. The material addresses standalone workflows as well as integrations enhanced through MCP. Its title is "A complete guide to building skills for Claude."